**Finding out what Claude has been doing across your organization**

An admin reviewing Claude's work in Claude Tag picks a record to match the question. Scheduled routines and network events are on the Activity page in admin settings. What Claude has saved is in the memory files, which exist per workspace and per channel with its own memory. For who performed an action in a connected tool, look at that action's attribution and at the connected service's own audit log. Session transcripts are read through the Compliance API and require the Enterprise plan. Together these five sources are Claude Tag's audit trails.